An export that gathers members' projects, artifacts, files, and chats together with their session transcripts can run on one permission in Claude Enterprise. That same permission also returns organization users, group members, and, as a beta feature, user preferences. It is `read:compliance_user_data`, selected on an Enterprise Admin API key, and it returns nothing useful unless the Compliance API has been switched on.